**A lookup table with no default**

An open-source toolkit for community chat bots maps each rejection reason to a fix and crashes on anything outside its list. The maintainer wants a handler that survives API updates.

The reasons come from message threads on the Claude API (beta, header `message-threads-2026-08-12`). A 400 `thread_unsupported_request` error means the request uses a feature or organization setting that threads don't support, and `error.details.unsupported` names it when present. The fix is to remove that feature or to send the full conversation without `thread`.

The API can add new values, so an unrecognized one should lead to a request without `thread`. Each error also names only one condition even when several apply, so a corrected request can be rejected for another reason. In Python, with the toolkit's own `fixes` table and functions:

```python
values = details.get("unsupported") or []
if values and all(v in fixes for v in values):
    remove_features(values)
else:
    send_full_conversation_without_thread()
```